Attaching a long PDF to a request to Claude has a cost: the file uses up many tokens. Search results passed along with a question take up room in the same way. Both kinds of material end up in one place, Claude's context window, and that window has a limit. Knowing how many tokens a file costs is therefore part of deciding what to send to Claude.